`/guide` is the Abo Fles plugin command for what to do next. It returns one prioritised line drawn from the ledger, the memo and the context size. The Claude marketplace listing names things it covers, among them an open FAIL, an unasked question, owner decisions and open items, escalation, old saved items and background agents.

```
/guide
```